Daniel is reviewing a contribution to the Model Context Protocol (MCP) schema. The author marked an outgoing field with a loose "old, avoid" comment, and Daniel wants the form that the project agreed on.

SEP-2577, the proposal created 2026-04-14 that deprecates Roots, Sampling and Logging, sets that form. Each deprecated item SHOULD receive a JSDoc `@deprecated` tag with a brief explanation. Its example is the client capability for listing roots:

```typescript
/**
 * Present if the client supports listing roots.
 *
 * @deprecated Deprecated as of this specification version. Will be included
 * in all versions released within one year, then may be removed.
 */
roots?: {
  listChanged?: boolean;
};
```

Daniel asks for the loose comment to be replaced by a tag in this style, leaving the field in place, since the proposal removes nothing. The SEP is Final and a historical record; the current specification is authoritative.